An incident report from @Claude in Slack may close with a single line recommending a connector for certain tools. That line appears when the investigation had to rely on pastes and exports because those tools were missing. The reasoning given in the claude-tag-oncall README is that read-only access alone covers the whole investigating side, and that Claude can investigate and resolve issues on its own once it has agent connectors, which are connections an admin configures under Claude's own identity.